An error that explains the problem and its fix, offers no apology, avoids vagueness about what happened and uses the interface's voice instead of a person's meets the standard Claude is given for failure states. Empty screens get similar handling, since each one invites the user to act. Failure and emptiness are both meant to give direction rather than set a mood, according to the frontend-design skill in Anthropic's claude-plugins-official repository.